Amara administers Claude Enterprise for a diversified company and reviews spend for everyone once a month. One of the groups she is onboarding is a regulated unit whose spending already has separate oversight, and its head asks whether Amara's monthly look is all the review it will get.

In a Claude Enterprise deployment, a regulated group whose spend needs separate oversight should have a spend review of its own, with its own owners. That review is an addition: it sits on top of whichever cadence the rest of the organization runs, whether monthly, biweekly or weekly. Amara keeps her organization-wide pass over the analytics dashboard as it is, and she works with the unit to name the people who own its separate review. Those owners can get usage and cost for their group from the Analytics API, which breaks both down by group.